Fable and Mythos models are supported by Claude Managed Agents (beta) in addition to Opus, Sonnet and Haiku models. The Fable IDs are `claude-fable-5-2`, `claude-fable-5-1` and `claude-fable-5`. The Mythos IDs are `claude-mythos-5-2`, `claude-mythos-5-1`, `claude-mythos-5` and `claude-mythos-preview`. As with any supported model, the ID goes in the `model` field of the agent definition.